Customer-managed encryption keys (CMEK) for Claude Enterprise include the ability to revoke the key. With CMEK, an eligible organization encrypts certain new Claude data at rest using a key held in its own cloud account rather than one Anthropic manages, and the organization can revoke that key. Anthropic points to the CMEK docs for an explanation of what revocation covers.